On a freshly issued laptop, a backend developer can clone the team's private repository by hand after typing her key's passphrase. Adding the same repository as a plugin marketplace in Claude Code, with an address like `git@host:path.git`, fails.

Claude Code runs `git` with interactive prompts turned off, so there is no moment at which she could type that passphrase. Two conditions must hold for an SSH clone of a private marketplace. First, the key has to work without a passphrase prompt, for example because it is loaded in `ssh-agent`. Second, the host must already appear in `known_hosts` on her machine. Once she has loaded the key into the agent and confirmed the host entry, she can run `/plugin marketplace add` again with the same address.